**Looking up RBAC Groups in a Claude Enterprise tenant**

To see which RBAC Groups exist in a Claude Enterprise tenant, a caller of the Claude organization API sends a GET request to the collection path:

```
GET /v1/organizations/rbac_groups
```

When the group's ID is already known and only that group is needed, appending the ID to the path retrieves it directly:

```
GET /v1/organizations/rbac_groups/{rbac_group_id}
```

The first call is named List RBAC Groups, and the second is named Get RBAC Group.